An app that streams Claude's responses can leave users looking at an empty screen during long reasoning. To fill that gap, the Claude Messages API can stream brief lines describing the work in progress, such as "Outlining the bulk copy and change capture step." These lines are called thinking titles. Only select models support them, and the feature's status is beta. Because of that status, a developer sends the beta header `thinking-display-titles-2026-12-01` on every request that uses them.